A `requires_action` idle, meaning a `session.status_idle` event with that `stop_reason.type`, hands the next move in Claude Managed Agents to the client. The agent is waiting for a client-side event such as a tool confirmation or a custom tool result, so the client sends it and keeps reading the stream. One exception applies to self-hosted sandboxes. When no pending call exists to answer, the worker has failed the work item it claimed, and a loop that keeps waiting would never finish.